**Why a running Claude Tag session still follows old Bundle instructions**

A Claude Tag session that was already in progress when its Bundle's instructions were edited continues with the instructions it had at its start. Only sessions begun after the edit pick up the new text. This is the documented behavior of Update Bundle, the beta Organization API endpoint from Anthropic that changes a Bundle's name, description, or `instructions`:

```
POST /v1/organizations/claude_tag/bundles/{bundle_id}
```